**Need the list: which Claude models hold on to thinking from every previous turn?**

On the Claude API, these models keep the thinking blocks you send back from all earlier turns by default:

- Claude Fable 5.2, Claude Fable 5.1 and Claude Fable 5
- Claude Mythos 5.2, Claude Mythos 5.1, Claude Mythos 5 and Claude Mythos Preview
- Claude Opus 5.6, Claude Opus 5.5, Claude Opus 5, Claude Opus 4.8, Claude Opus 4.7, Claude Opus 4.6 and Claude Opus 4.5
- Claude Sonnet 5.6, Claude Sonnet 5.5, Claude Sonnet 5 and Claude Sonnet 4.6
- Claude Haiku 5.5

Watch the Haiku versions: Claude Haiku 5.5 keeps everything, but Claude Haiku 4.5 keeps only the turn in progress. Keeping all turns is a default, and thinking block clearing can change it.